**Following child thread activity from the primary stream (Bedrock Managed Agents, beta)**

In a Managed Agents session on Amazon Bedrock, the primary stream shows when a child thread starts executing and when it stops to wait for input, because those notices are cross-posted there in addition to appearing on the thread's own stream. The start of execution is reported as `session.thread_status_running`, while a thread that has yielded and needs input is reported as `session.thread_status_idle`.